**Q: How do I delete a Claude Code hook? And do I have to restart afterward?**

For a hook defined in a settings file, open that file and delete the hook's entry. If you don't know which file holds it, type `/hooks` in a terminal session and select the hook to see where it's defined. That menu is read-only, so the deletion happens in the file itself.

A restart normally isn't needed. Claude Code's file watcher normally picks up direct edits to hooks in settings files automatically. Deleting the entry is also how you stop a single hook, because there is no way to disable an individual hook while keeping it in the configuration.